**Worked Example: Investigating a Slow Dashboard with Chrome DevTools MCP**

Suppose a developer has a web dashboard that feels slow and has Claude connected to Chrome through the Chrome DevTools plugin from the Claude marketplace. Three example prompts from the plugin's listing fit this investigation.

The developer begins with the page in motion:

```
Record a performance trace while I scroll the page and tell me what's slow
```

A performance trace is a recording of the browser's activity over a stretch of time. The plugin records such traces, along with memory snapshots, in order to diagnose bottlenecks. Its listing also says that it provides actionable performance insights, including CrUX field data.

Next comes an audit of the page:

```
Run a Lighthouse audit on this page and summarize the results
```

Running Lighthouse audits is one of the plugin's performance capabilities, and the prompt asks Claude to condense the outcome.

The developer then turns to what the dashboard fetches:

```
List all network requests made when the dashboard loads
```

Inspecting network requests belongs to the plugin's network analysis and debugging side. If a request or script looks suspect, further tools are on hand. Claude can read console messages with source-mapped stack traces, which point back to the original source code. It can also capture screenshots, take snapshots of the DOM (the page's element structure), and execute JavaScript in the page context.